`error.details.failed_checks` lists the problems found when a check fails on the Admin API activate request for an Amazon S3 bucket registered as External Storage, the customer-owned storage of Enterprise Frontier Safeguards (beta). Every entry is an object with `check`, `role`, and `message`. The list arrives in a 400 error whose `error.details.error_code` is `storage_verification_failed`. Correct each listed problem, then call activate again. An entry whose `check` is `already_registered` is the exception and has a separate fix.